**Naming a Claude deployment in Microsoft Foundry for the Office add-ins**

A Claude model deployment in Microsoft Foundry that carries a custom name does not satisfy what Claude's Office add-ins need for a direct connection. The deployment has to keep the default model ID as its name, such as `claude-opus-4-8`, and the Foundry resource must hold one or more deployed Claude models. Both conditions belong to Foundry direct, one of the third-party connection paths of Claude for M365.